Three timestamps puzzle an engineer at a ski resort's lift-pass service. In a decoded agent sign-in token, the "not before" time is earlier than the issue time, and the expiry is under a minute away. It looks like a broken clock.

The token is a workload authorization grant, the JWT that identifies a Claude Managed Agents agent to an authorization server (beta, available by request). A grant expires at most 45 seconds after it is issued. Anthropic's example has the same pattern:

```json
{
  "iat": 1796745600,
  "nbf": 1796745585,
  "exp": 1796745645
}
```

Here `exp` is 45 seconds after `iat`, and `nbf` is 15 seconds before `iat`. The server checks that the current time falls between `nbf` and `exp`. If it also checks `iat`, the signing time, it allows a few seconds of clock skew.